**Q: My understanding is that GC AI wants legal teams to keep pace with the business and play a more strategic role. Is that a fair reading of where the company says it's going?**

Yes, that matches what its leadership has said. Cecilia Ziniti, Co-founder and CEO of GC AI, a Claude-powered platform for in-house legal teams, described the plan in the Claude customer case study on the company. She said the roadmap is focused on "making the legal function operate at the speed of the business and driving more agency across all a company's legal needs." She then spelled out the result she has in mind: "That means proactive legal operations and more strategic impact." Her remarks describe the focus of GC AI's roadmap, so they are goals the company has stated.